**Q: If I bind `y` in Claude Code's `Confirmation` context, it only fires on yes/no questions, correct?**

No, its reach is wider. Claude Code dialogs use `confirm:yes` to accept and `confirm:no` to cancel even when they aren't asking a yes-or-no question. A bare letter such as `y` or `n` that you bind in the `Confirmation` context of `~/.claude/keybindings.json` therefore also acts on dialogs that never display that letter as a key. With `y` mapped to `confirm:yes`, pressing it can accept such a dialog.

You may not need the binding at all. Any dialog that shows `y` and `n` as its keys reads those letters directly, with nothing configured.